A platform engineer at a logistics company runs Claude Code through Amazon Bedrock, and a sister team runs it through Microsoft Foundry. She wants to know whether Claude can keep an eye on a running process on either cloud, since her group standardized on those providers.

Anthropic's changelog announced that Claude Code's Monitor tool, along with plugin monitors, is now supported on Amazon Bedrock, Google Cloud, and Microsoft Foundry. Monitor is the tool that lets Claude watch logs and status as they change: it runs a command in the background and passes each line of output to Claude.

The one condition she has to check is the version. Support on these three clouds requires Claude Code 2.1.310 or later, so both teams need to be on at least that release.